An Enterprise Primary Owner in Claude may need two different exports. Conversation data and user data come from the organization data export, started with "Export Data" under Organization settings > Data and privacy. Exporting the organization's audit logs follows a different set of steps, found under the title "How to access audit logs" in the Claude Help Center.